# Design note: MCP server choices that prevent Claude Code tool errors

Authors of MCP (Model Context Protocol) servers make three decisions that affect how Claude Code copes with their tools.

**Which tools can be repeated.** A call to an HTTP MCP server can lose its connection before the server answers. Claude Code is able to repeat such a call when the author has marked the tool as safe to repeat. Apply the marking only where a second call is harmless, and leave it off any tool that would duplicate its action, such as one that creates issues.

**How a permission prompt tool is registered.** A tool given to Claude Code through `--permission-prompt-tool` answers allow or deny for other tool calls, and its response can't include `structuredContent`. Since an MCP SDK may attach that field without being asked, registration has to suppress it:

| Library | Registration |
| :- | :- |
| `FastMCP` or `MCPServer` from `mcp.server` | Pass `structured_output=False` |
| `FastMCP` from `fastmcp` | Pass `output_schema=None` and return a string |
| MCP TypeScript SDK | Omit `outputSchema` |

An unreadable answer produces `Permission prompt tool returned an invalid result`, and the call awaiting permission doesn't run.

**How large that tool's answer grows.** The answer has two fields that can swell: `updatedInput`, which an `allow` uses to change the input, and `message`, which gives the reason for a `deny`. When the invalid result error occurs only for inputs around 40 KB and above, keep the input out of both fields. A design that has to rewrite inputs of that size needs a higher output limit for the prompt tool.